**Message threads: two differences at `schema_enforcement_failed`**

Message threads on the Claude API depart from the usual handling of `schema_enforcement_failed`, the stop reason that models later than Claude 5.5 can give for structured output that misses its schema. First, the failed response can stay in the thread. Resend in a new create request, starting a new thread that omits it. Second, a stream on a thread ends with an `error` event if part of a strict tool call (`strict: true`) had already been sent.